**Which errors should my token isolation tests expect?**

*Adding integration tests for Linked billing. I want to assert that one customer's OAuth access token can't reach beyond that customer. What status codes do I assert on?*

Two cases are worth asserting in Linked billing (Claude Platform OAuth, beta).

For the first, send a request with the customer's access token that names another of your user profiles. It gets `400 invalid_request_error`.

For the second, refresh the customer's tokens, wait a few minutes, and send a request with the earlier access token. It gets `401 authentication_error`. Build the wait into the test, because the earlier token stops working within a few minutes of the refresh and may still be accepted right afterward.